**`Effort '<level>' isn't available with thinking turned off on this model`**

`Effort '<level>' isn't available with thinking turned off on this model` is a Claude Code request error that appears when an effort level cannot be used on the current model because thinking is turned off. Effort level and thinking are two model settings, and the message names the level that conflicts. A second request error, `effort '<level>' is not supported when thinking is disabled`, reports the same kind of conflict in different words. Both apply in the CLI, the Desktop app and cloud sessions.